**Our folder layout makes no sense to outsiders. What helps Claude Code find its way around?**

Build a codebase map. For code that isn't consolidated in a conventional directory structure, Anthropic's article "How Claude Code works in large codebases" recommends a lightweight markdown file at the repo root that lists each top-level folder with a one-line description of its contents. Claude can scan it like a table of contents before opening files. If you have hundreds of top-level folders, layering works best: the root file covers only the highest-level structure, and subdirectory CLAUDE.md context files supply the next level of detail, loading on demand as Claude moves through the tree. In simpler cases, @-mentioning the specific files or directories Claude should reference can do the same job.